**Audience of AI Fluency for Scientists (beta)**

AI Fluency for Scientists (beta), a Claude Academy course, is intended for working scientists in the life sciences. It addresses three kinds of researcher: those at the bench, those doing computational work, and those in clinical roles. The course requires no AI experience, so a life scientist who has never used an AI tool can take it.